**Q: SmartBear plugin for Claude: just a single connector, running locally?**

Yes on both counts. Under "What's included," the SmartBear plugin's page in the Claude marketplace lists one component, a connector named Smartbear, labeled "Runs on your computer." That means the connector runs on the user's own machine. Although the plugin connects Claude to several SmartBear tools, such as BearQ, QMetry, QTM4J and Reflect, through the SmartBear MCP server, it does not list a separate connector for each tool. The Smartbear connector is the only item the plugin includes.